**IAM policies for team access to an EFS bucket**

Your own users' IAM policies are where team access to a customer-owned Amazon S3 bucket is granted under Enterprise Frontier Safeguards (EFS), which is in beta. Nothing that the setup file creates has to change. Scope the S3 permissions to `transcripts/` and the four review prefixes: `review-cases/`, `review-responses/`, `review-summaries/`, and `review-notices/`. Don't grant S3 access to any other prefix in the bucket.